To shave off latency, a developer building a server administration agent executes each of Claude's tool calls the moment it finishes streaming. One tool edits firewall rules. In this design, a rule could be changed by a response that's then declined.

The reason is timing. Safety classifiers on Claude Platform check a response while it streams and can stop it, which is called a streaming refusal. A refusal can come after a tool call has already streamed, and the stop reason arrives only at the end. The agent should hold any tool that changes something until it has the stop reason. In the Messages API, that means waiting for the `message_delta` event and reading `stop_reason`. If the value is `"refusal"`, the firewall edit doesn't run.